Your vendor-evaluation agent clicks a "Pricing" link, and the site opens it in a new tab that Claude never requested. Unless you report it, Claude would have to call `list_tabs` to discover that tab.

In the browser use tool (`browser_toolset_20260801`), answer the click with a text acknowledgment plus a `browser_state` block. List all tabs, mark whichever one your executor left active, and name the new one in `state_changes`:

```json
{
  "type": "tool_result",
  "tool_use_id": "toolu_01EgTXj1FjE2FCTt2zNFWLao",
  "toolset_name": "browser",
  "content": [
    { "type": "text", "text": "Clicked element ref_5." },
    {
      "type": "browser_state",
      "tabs": [
        { "tab_id": "tab-1", "title": "Documentation", "url": "https://example.com/docs", "active": true },
        { "tab_id": "tab-2", "title": "Pricing", "url": "https://example.com/pricing" }
      ],
      "state_changes": [{ "type": "tab_opened", "tab_id": "tab-2" }]
    }
  ]
}
```

Claude receives `Clicked element ref_5.` followed by a `Tab Context` footer that the API renders, showing both tabs. The `tab_id` in the `tab_opened` entry must also appear in `tabs`.